**Our Git-synced plugin has both `Read.md` and `read.md`, and its content scan errored. Are the two related?**

They very likely are. When a Plugins API content scan ends with `status` `errored` and `reason` `scan_invalid_archive`, the scan refused or could not process the version's archive. One cause is two file paths that differ only in letter case, Unicode normalization, or trailing dots and spaces, and your pair differs only in case. Rename one of the files.

Very repetitive content is another cause of the same `reason`. Either way, change the files and store a new version, because scanning the same archive again does not help. Requests that send the `ce-plugins-2026-09-01` beta see this `reason` with hyphens in place of underscores.